On data retention, Claude Managed Agents (beta) is classed as not eligible for Zero Data Retention (ZDR). The reason lies in its sessions, the running agent instances that perform tasks. They are stateful resources, and each session's transcript stays stored until you delete it. A single exception applies: self-hosted Managed Agents, in which the whole service runs on your own infrastructure, is eligible under Legacy ZDR.